The workspace without Enterprise Frontier Safeguards (EFS) carries requests for two kinds of end customer: those who aren't eligible for EFS, and those who get neither EFS nor zero data retention (ZDR) from the platform. Such a customer still has a user profile. The platform creates one if none exists, leaves it unmarked, and includes the profile's ID on the customer's requests.